**How to allowlist individual MCP tools in Claude Managed Agents**

An MCP (Model Context Protocol) server can expose more tools than an agent needs. The `mcp_toolset` entry lets you turn on just the ones you name.

First, declare the server with its required `type` (`"url"`), unique `name` and `url`, the Streamable HTTP endpoint. Second, point an `mcp_toolset` at it through `mcp_server_name`. Third, disable everything by default and enable tools one by one:

```json
{
  "mcp_servers": [
    { "type": "url", "name": "linear", "url": "https://mcp.linear.app/mcp" }
  ],
  "tools": [
    {
      "type": "mcp_toolset",
      "mcp_server_name": "linear",
      "default_config": { "enabled": false },
      "configs": [
        { "name": "TOOL_NAME_FROM_SERVER", "enabled": true }
      ]
    }
  ]
}
```

Replace the placeholder with the bare tool name exactly as the server reports it. A `configs` entry here accepts three keys and no others: `name`, `enabled` and `permission_policy`. Leave out `type`, and don't carry over the web settings that `web_search` and `web_fetch` take in the agent toolset.

To adjust the list for a session already under way, wait until it is `idle` and call `sessions.update()` with a replacement `agent.tools`. The same call can replace `agent.mcp_servers`. Only that session is affected, and the agent object keeps its original definition. Credentials can't be changed this way, since `vault_ids` can be set only when the session is created.